**Two questions that settle how to ship Claude's Slack settings**

Is the rest of your configuration already in Terraform? Do you want a plan to look over before Claude's settings change in Slack? Two yes answers point to Terraform for Claude Tag, which sends those changes through your infrastructure review. A different situation is a team with a pipeline of its own: it should sync settings from version control with the Claude Tag API instead. That API is in beta and requires a Claude Enterprise organization.